**A workflow is running in Claude Code. Where can I watch it or put it on hold? And can I keep one after it finishes?**

All of that happens in the workflow progress view, which you open with the `/workflows` command:

```
/workflows
```

From that view you can watch, pause, resume or save workflows. It covers running workflows and completed ones, so a workflow that has already finished is still there for you to save. Don't confuse it with `/workflow-authoring`, a separate skill that loads reference material for writing workflow scripts.